Smart routing on Base44 automatically draws on Claude's strengths for starting new apps and refining interfaces. It sets defaults only: users of the app-building platform keep full control to override them and can choose their model directly. Anthropic's case study on Base44 reports that many users choose Claude manually, and that they frequently select it for those same two tasks.